**Q: We have Java, C# and Rust services calling Claude Models on Google Cloud (Anthropic managed). How does each one override the project and workspace from the environment?**

All three beta clients for this platform (the Anthropic-operated Claude API reached through a Google Cloud project) let explicit values beat the environment variables, each on a different object:

- **Java:** call `.project()` and `.workspaceId()` on `GoogleCloudBackend.builder().fromEnv()`. The class is in `com.anthropic.googlecloud.backends`.
- **C#:** set `Project` and `WorkspaceId` on `GoogleCloudClientOptions`.
- **Rust:** call `.project()` and `.workspace_id()` on `google_cloud::ClientBuilder::from_env()`.

The project value is your Google Cloud project ID, and the workspace value is the Anthropic workspace ID starting with `wrkspc_`. Once set this way, they take precedence over `ANTHROPIC_GOOGLE_CLOUD_PROJECT` and `ANTHROPIC_GOOGLE_CLOUD_WORKSPACE_ID`.